For tool additions and removals to outlast the messages that made them, the summary has to record them, be returned untouched, and travel with the right header. Recording happens in the `tool_changes` field of the `compaction` block, which Claude API on-demand compaction (beta `compact-2026-09-04`) fills in when the summarizing request carried a second beta header. That same header must accompany every later request containing the block. Its value is `inline-tools-2026-09-15`.